**Can someone give me a curl one-off to check an RBAC Group?**

Hi all! Before I write any real code I'd love to poke at one of our Claude RBAC Groups from the terminal and see what comes back. What would the command look like?

**Answer:** Set `RBAC_GROUP_ID` to the group's ID and `ANTHROPIC_API_KEY` to your key, then run:

```bash
curl https://api.anthropic.com/v1/organizations/rbac_groups/$RBAC_GROUP_ID \
    -H 'anthropic-version: 2026-10-21' \
    -H "Authorization: Bearer $ANTHROPIC_API_KEY"
```

That command calls Get RBAC Group, a beta organization endpoint of the Claude API that returns one group as JSON. The `anthropic-version` header is optional, and the `Authorization` header carries your API key. Your organization must be a Claude Enterprise organization, because the RBAC Groups API is offered to those alone.